**Fixed the DNS record that got our webhook endpoint disabled. What now, and do we receive the events from the gap?**

Re-enable the endpoint in the Claude Console. All three auto-disable cases for Claude Managed Agents webhooks (beta) are reversible once you resolve the issue: a `3xx` redirect response, a URL that resolves to a non-public IP address, and sustained delivery failures. The exception is an endpoint you've replaced with a new one, which you don't re-enable.

The gap stays empty, though. Events emitted while the endpoint was disabled aren't replayed after you turn it back on. To catch up on the state of your sessions or other resources, list or fetch them through the API.